**Five mistaken beliefs about image coordinates from Claude**

*"My image is under the edge limit, so Claude didn't resize it."* Claude enforces two limits on an image: a maximum side length and a budget of visual tokens (one token per 28×28 pixel patch). The token budget can force a resize while both sides are comfortably within the edge limit. Missing this is the most frequent reason that boxes from Claude land in the wrong place.

*"The edge limit usually decides the final size."* It decides only for elongated images, such as a panorama or a tall phone screenshot. Nearly all photos and screenshots get their final size from the visual token limit.

*"An image that already fits reaches the model untouched."* Claude pads every image, whether it was resized or not. The padding extends the bottom and right edges to the next multiple of 28 pixels, which turns 924×1307 into 924×1316. Claude perceives the padded image, but the added strip is empty, and all real content stays in the un-padded region.

*"A 0-to-1000 scale is the cleanest thing to ask for."* Claude handles requests for normalized coordinates poorly. Ask for absolute pixel coordinates, spell out the layout (for example `[x1, y1, x2, y2]` for the top-left and bottom-right corners), and normalize afterward in your own code if you need to.

*"I can upload a PDF and draw the returned boxes on the page."* With PDF support, pages are rasterized to images on the server at dimensions you don't control, so the coordinates can't be reliably placed back on the page. Render the pages to images yourself, resize them to the size Claude will process, and send those images.